A travel planner app calls a flight search tool, then a hotel tool, then a train timetable. Its developer is sketching where in that sequence Claude gets a chance to reason, and assumes that all the reasoning has to happen before the first search.

That assumption describes a turn without interleaved thinking, where Claude thinks a single time, at the start of its turn. Interleaved thinking, the Claude Platform feature for reasoning between tool calls, adds more opportunities: Claude can think again after every tool result. In the planner, Claude could consider the flight results before searching hotels, and consider the hotel results before checking trains. The Messages API has this on by default as part of adaptive thinking, so the developer should allow for thinking partway through the loop.